Preparing payroll transfers, drafting invoices and answering questions about a business's numbers are repetitive jobs that small business owners can hand to AI agents inside their banking app. Agents for that purpose were built in late 2025, with Claude, reached through Amazon Bedrock with AWS as partner, handling their most complex work. According to Anthropic's customer case study, the builders were the 15 people of the AI Lab at Qonto, and the agents live in the Qonto app.